Teams on Microsoft Foundry, on Claude Models on Google Cloud in either the Anthropic managed or the Google managed form, on Claude Platform on AWS, on Amazon Bedrock or Amazon Bedrock (bedrock-runtime), or on the Claude API itself all see the same status, which is stable. ZDR (zero data retention) eligibility also applies, subject to restrictions for Covered Models. The feature carrying these listings is Claude's Messages API tool loop with thinking.